**Q: When Anthropic launched Agent Skills, what did it say was coming next?**

Anthropic named two goals when it introduced Agent Skills, the folders of instructions, scripts, and resources that Claude loads when needed. It said it was working toward simplified workflows for creating skills, and toward enterprise-wide deployment capabilities. The stated aim was to make it easier for organizations to distribute skills across teams.

Later, in an update dated December 18, 2025, Anthropic announced that it had added organization-wide management for skills, along with a directory of partner-built skills and publication of Agent Skills as an open standard.